# Troubleshooting: a resumed Agent SDK session ignores the new system prompt

**Symptom.** You return to a Claude Agent SDK session (TypeScript or Python) with `resume` or `continue`, passing a changed custom prompt or a changed `append`, the text added after the `claude_code` preset. Claude's next turn shows no sign of the edit.

**Cause.** This is the default behavior. Claude Code records the system prompt on the first request of a session and keeps using that record until the session is compacted. Your new text applies after that compaction, or in a new session.

Default recording of `append` and custom prompts needs Claude Code v2.1.265 or later, bundled from TypeScript SDK v0.3.265 and Python SDK v0.2.153. It is off in bare mode outside cloud sessions unless `snapshot: true` is set. Before v2.1.268, sessions that don't fetch feature flags rebuilt the prompt on each request.

**Fix when instructions must change in a running session.** Leave the system prompt alone and deliver the change through the conversation:

- Put the new instructions in the next user message.
- Or return `additionalContext` from a `UserPromptSubmit` or `PostToolUse` hook callback, phrased as a fact, such as "The workspace is now read-only". The SDK places that text in the conversation where the hook fired and does not alter the recorded prompt.

**Fix when you are tuning wording.** Set `snapshot` to false on the object form of the system prompt, preset or custom, and Claude Code rebuilds the prompt on every request. The field requires `@anthropic-ai/claude-agent-sdk` v0.3.257 or later, or `claude-agent-sdk` v0.2.153 or later. Keep recording on in production, since resuming with a changed prompt and recording off loses the session's prompt cache and, if the API enforces preserved thinking, Claude's earlier thinking.